When Anthropic Sandbox Runtime (srt) runs as root on Linux and each command dies with `Operation not permitted` while writing a uid map, a capability is missing, and `initialize()` refuses to start after bubblewrap confirms it. On Linux 5.12 and on older distribution kernels carrying the backport, mapping uid 0 in a user namespace requires that the creator held it. Running as a non-root user avoids the issue. Otherwise grant it in the caller's bounding set: it is `CAP_SETFCAP`, part of Docker's default set but dropped by `capsh --drop=cap_setfcap` and by a tightened `CapabilityBoundingSet=`.